# Welcome note for a new Safety Case reviewer

You are joining the team that reviews Safety Cases for our Claude Platform workspace. The workspace uses Enterprise Frontier Safeguards (EFS, in beta) with customer-owned storage, so its Transcripts and Safety Cases arrive in an Amazon S3 bucket in our own AWS account.

**Finding your way around.** Every kind of file has a prefix. Anthropic puts Transcripts under `transcripts/` and Safety Case files under `review-cases/`, `review-summaries/` and `review-notices/`. The fifth prefix, `review-responses/`, is where we write. Anthropic has no role that can write, change or delete anything there. Files under all five prefixes expire: the lifecycle rules in the setup file (the file from the Claude Console that built the bucket) remove them after the number of days set for each.

**How you get access.** Our AWS administrator adds permissions to your own IAM user's policy. The resources that the setup file created stay as they are. To read, you receive:

- `s3:GetObject` under those five prefixes
- `s3:ListBucket` on the bucket, with an `s3:prefix` condition that confines listing to the same five
- `kms:Decrypt` on the bucket's key

If you need a file's earlier versions, ask for `s3:GetObjectVersion` and `s3:ListBucketVersions`, which carry the same limits. Requests for S3 access to any other prefix will be declined.

**Writing a response.** Two more permissions go on top of the read set: `s3:PutObject` on `review-responses/*` and `kms:GenerateDataKey` on the key. When you upload, leave the bucket's default encryption in effect. A response encrypted under a different KMS key is one that Anthropic can't read.